**Choosing a group of Browser Use Demo tests by kind**

Skipping the integration tests of the Browser Use Demo, the Playwright browser automation example in Anthropic's claude-quickstarts repository, takes one command:

```bash
pytest -m "not integration"
```

The opposite selection, integration tests alone, and a run of the async tests are written like this:

```bash
pytest -m integration
pytest -m asyncio
```

All three commands filter the suite by pytest marker, a label attached to tests and passed to the `-m` option.